Private projects are within reach when a Claude Enterprise administrator works with project tags through the beta Admin API, since the tag scopes cover projects throughout the organization. Setting a tag on a project, removing one, or extending a tag's value list requires an Enterprise Admin API key holding `write:project_tags`. Seeing which tags exist, what values each lists and how projects are tagged requires `read:project_tags`.